`model_map` is the setting that lists models for a self-hosted Claude Managed Agents server whose `inference.provider` is `gateway`, meaning that model calls go to a model gateway that you run. Every model used through the gateway is added to it. A model newer than the server's release is no exception: add it to `model_map`, and restart your servers after the change.